`task_budget`, a Messages API feature, is a token-denominated budget that the model uses to pace itself within one agentic loop, and it is advisory. The session budget of Claude Managed Agents is a different feature: a hard, dollar-denominated cap on one session, enforced by the platform. It is set at session creation, with `amount` written in cents as an integer string, so `"500"` is $5.00. In the Python SDK:

```python
session = client.beta.sessions.create(
    agent=AGENT_ID,
    environment_id=ENVIRONMENT_ID,
    budget={
        "type": "limit",
        "max_list_cost": {"amount": "500", "currency": "USD"},  # $5.00
    },
)
```

The two differ in unit, in scope and in whether the platform enforces them.